Yusuf's tool converts old spreadsheet macros into scripts, working through them step by step. Every request carries three sampling settings that a former colleague tuned by feel, and Yusuf is switching the tool to Claude Opus 4.7.

The `claude-api` skill, bundled with Claude Code, handles both concerns through its `migrate` subcommand:

```text
/claude-api migrate this project to Claude Opus 4.7
```

For Claude Opus 4.8 and Claude Opus 4.7, the skill treats `temperature`, `top_p` and `top_k` as a breaking parameter change and removes all three from the request code. It also performs effort calibration, which means suggesting a starting value for `output_config.effort` on the target model. For coding and agentic use cases on these two models, that value is `xhigh`. Yusuf's macro converter is such a case, so `xhigh` is where he begins.